**Q: We run Claude Tag in a large organization. A colleague told me I no longer have to wait for the channel list to finish loading before I change a plugin on the admin pages. Is that true?**

Your colleague has it right. According to Anthropic's Claude changelog entry of Oct 20, 2026 about Claude Tag, edits on the admin pages in large organizations work while the channel list is still loading. Three kinds of edits are named: plugin, skill and bundle edits. The note appeared in the same entry, labeled Beta, that announced admins can set up Claude for a public Slack channel before Claude has joined it.